A developer integrating Claude Mythos 5.1 into a firmware-analysis tool wants to add a "turn reasoning on" switch to the settings screen. She also wonders what level of work the model puts in if she configures nothing.

No such switch is needed. Claude Mythos 5.1 uses adaptive thinking, in which the model decides how much to think, and on this model it is always on. The control she has is the effort parameter, which steers adaptive thinking.

On the Claude API, the default effort for Claude Mythos 5.1 (`claude-mythos-5-1`) is `high`, so requests that leave effort unset run at `high`. Defaults vary across models: Claude Opus 5.6 and Claude Sonnet 5.6 default to `medium`. Her settings screen should expose effort. Only organizations verified through Anthropic's verification programs can use Claude Mythos 5.1.